Seeing a draining Amazon S3 bucket survive the first delete attempt is normal on Claude Platform in the Enterprise Frontier Safeguards (EFS) beta. With the Admin API, the first call returns a 400 error with `external_storage_in_use`. If the External Storage then shows `status.removal_started` as `true`, resend this Python SDK call every few minutes until it succeeds:

```python
client = anthropic.Anthropic()

client.beta.organization.external_storage.delete(
    "estrg_01SDCCSbTxrXDpWc1phhtcfK"
)
```

In the Claude Console, a row that lingers an hour is a matter for your Anthropic account team, while one still listed a few minutes after **Delete** needs the menu item **Finish deleting**.